**Q: I keep seeing something called kotlin-lsp among Anthropic's Claude Code plugins. What is it actually for?**

kotlin-lsp is a plugin in Anthropic's claude-plugins-official repository, where it lives under `plugins/kotlin-lsp`. The `/plugins` folder holds the internal plugins that Anthropic develops and maintains. Its README describes it as a "Kotlin language server for Claude Code, providing code intelligence, refactoring, and analysis." Those are its three stated areas: code intelligence, refactoring, and analysis, all aimed at Kotlin source code. If you work on a Kotlin project with Claude Code, this is the plugin that supplies Kotlin language server support, and it covers files ending in `.kt` and `.kts`.